On a `user.define_outcome` event, `max_iterations` caps the number of iterations in the Claude Managed Agents (beta) loop where the harness grades the work against a rubric and the agent revises it. The field may be omitted, in which case the value is 3. The highest value it allows is 20. This TypeScript example sets that maximum, with `STARTER_RUBRIC` holding the rubric text.

```typescript
await client.beta.sessions.events.send(session.id, {
  events: [
    {
      type: "user.define_outcome",
      description: "Write a competitor-pricing report as report.md",
      rubric: { type: "text", content: STARTER_RUBRIC },
      max_iterations: 20, // optional; default 3, max 20
    },
  ],
});
```